**Q: Code Mode is on in Claude Code, but I only see diffs and commands. Where's the JavaScript Claude supposedly wrote?**

That view is expected. In Code Mode, the experimental Claude Code feature in which Claude writes JavaScript to make its tool calls, the conversation shows you the tool calls, such as an edit's diff, and leaves the code out. To read the code, press `Ctrl+O`, which opens the transcript viewer. Each piece of code is listed there as a collapsed **Code** row, and the row comes with a hint that tells you how to expand it.